Two places keep a copy of the forward proxy address that you give a Claude Enterprise MCP tunnel installed with Helm: the pod spec and the Helm history. That makes the address a poor home for credentials. If your forward proxy normally asks for them, favor a rule that lets the tunnel stack pass with none, and write a plain address in `values.yaml` for `HTTPS_PROXY`:

```yaml
- {name: HTTPS_PROXY, value: "http://proxy.example.corp:3128"}
```